Two opposite bugs follow from gating Claude Managed Agents confirmations on a tool's configured policy. A handler that replies only for `always_ask` tools overlooks `auto` calls that the server could not decide, and those calls go unanswered. A handler that replies to every `auto` call also replies to ones the server already denied, and a `user.tool_confirmation` for such a call gets a 400. One per-event test avoids both, because it includes the undecided calls and excludes the denied ones. In TypeScript it reads:

```ts
const needsConfirmation = event.evaluated_permission === 'ask'
```